**We run some workloads on the Claude API, some on Claude Platform on AWS, and may add the Anthropic-managed Google Cloud offering. Does image support line up across those three?**

Yes, vision availability is identical on all three. The Claude API, Claude Platform on AWS, and Claude Models on Google Cloud (Anthropic managed) each support image input through the Messages API and through Claude Managed Agents, for all Claude models. None of them carries a base64-only restriction on image sources.

Watch out for similarly named neighbors. Amazon Bedrock is a different offering from Claude Platform on AWS, and Claude Models on Google Cloud (Google managed) differs from the Anthropic-managed one. Both of those neighbors accept only base64-encoded images.